**Does skill-creator's analyzer only grade the losing side on how well the skill's instructions were followed? I figured the winner gets a pass.**

Both sides are graded. The `instruction_following` object in `analysis.json`, the post-hoc analyzer's output in the skill-creator plugin (anthropics/claude-plugins-official), contains a `winner` entry and a `loser` entry. Each one has a numeric `score` and a list of `issues`. In the schema's sample, the winner scores 9 and still has an issue for skipping an optional logging step. The loser scores 6, and one of its two issues is inventing an approach instead of following step 3.

```json
{
  "instruction_following": {
    "winner": {
      "score": 9,
      "issues": ["Minor: skipped optional logging step"]
    },
    "loser": {
      "score": 6,
      "issues": [
        "Did not use the skill's formatting template",
        "Invented own approach instead of following step 3"
      ]
    }
  }
}
```